A historical society has scanned 180,000 newspaper clippings, and a volunteer developer wants Claude to tag each one by topic. She plans to hand over everything in a single bulk submission and wonders whether it will be accepted.

It needs splitting. The Claude Message Batches API (`POST /v1/messages/batches`) processes Messages API requests asynchronously, and one batch holds up to 100,000 requests or 256 MB. Both ceilings matter. With one request per clipping, 180,000 clippings exceed the request count, so they need at least two batches. If each request is large, for instance because it carries a scanned image for vision, the 256 MB size limit can be reached well before request number 100,000.

Her Go code therefore tracks both the count and the total size while filling the `Requests` slice of `anthropic.MessageBatchNewParams`, and starts a new batch before either limit is crossed.